# Design note: a task monitor for MCP SEP-1686

This note sketches a client-side panel that shows running and finished tasks. It targets SEP-1686 (Tasks, created 2025-10-20), a Model Context Protocol proposal that stands as a historical record of the experimental tasks feature in the `2025-11-25` specification. The client is the requestor, which sends task-augmented requests, and the server is the receiver, which executes them.

**Filling the panel.** The panel calls `tasks/list`, whose one parameter is the optional string `cursor`. Receivers SHOULD paginate with cursors to limit how many tasks come back at once, and they MUST supply `nextCursor` when more remain. The panel keeps requesting pages until that field is absent.

**Refreshing a row.** For a single task, the panel sends `tasks/get` with a `taskId` string and reads this TypeScript shape:

```typescript
{
  taskId: string;
  status: TaskStatus;
  keepAlive: number | null;
  pollFrequency?: number;
  error?: string;
}
```

`keepAlive` reports the actual retention in milliseconds, and `null` means unlimited. `pollFrequency`, when present, suggests the polling interval in milliseconds. `error` carries a message if the status is `failed`.

**Labelling states.** The panel needs seven labels. `submitted` marks a request that is received and queued, `working` one being processed, and `input_required` one waiting on more input from the requestor. `completed` means success with results available, and `cancelled` means the request was stopped before completion. `failed` and `unknown` cover errors.

**Offering removal.** Each row gets an action that sends `tasks/delete`. Requestors SHOULD promptly delete tasks that contain sensitive data rather than leave cleanup solely to `keepAlive` expiration. Receivers MAY reject the request, so the action must be able to report a refusal.